A novelist on Claude Pro abandons a subplot and deletes the long chat in which she developed it. The conversation vanishes from her sidebar at once, and she is curious whether it is now gone everywhere or only from her view.

Deletion on Claude's consumer products, such as Claude Free and Claude Pro, has two timings. The conversation is removed from the user's conversation history immediately, which is what she saw. It is then deleted from Anthropic's back-end systems within 30 days.

No extra step is described for the back-end removal: she deletes the conversation on claude.ai, in Claude for iOS or in Claude for Android, and confirms with the prompt. Other data associated with her account, like projects and account information, is kept until she deletes it or deletes her account.